A backend engineer at a ticketing startup hears that the operations team wants to link Claude to their payment provider. She wonders whether the link is only for people who read dashboards or whether it also matters to someone who writes integration code.

The Cashfree listing on the Claude marketplace speaks to both groups. It says the Cashfree connector is built "for both operational visibility and developer workflows". It also says the connector "is evolving beyond dashboard actions to support the full suite of Cashfree, Payouts, SecureID, PPI, and Partners APIs used in real-world integrations".

The tense matters for her planning. The listing describes that wider API support as something the connector is evolving toward, not as finished work. To see which tools the listing names, she can read its tool list at claude.com/marketplace/plugins/cashfree, which includes `create_order`, `get_payment_by_id` and `fetch_simulation`.